**Lab exercise: print the call that Claude makes, without running anything**

In this exercise you give `claude-opus-5-6` one function through the Python SDK for the Claude API and inspect what comes back. The feature is tool use, or function calling: Claude can call functions supplied by you or by Anthropic, it chooses when to do so from the user's request and the tool's description, and it returns a structured call.

```python
import json
import anthropic

client = anthropic.Anthropic()
tools = [{
    "name": "get_weather",
    "description": "Get the current weather for a given location.",
    "input_schema": {
        "type": "object",
        "properties": {"location": {
            "type": "string",
            "description": "City and state, e.g. San Francisco, CA",
        }},
        "required": ["location"],
    },
}]
response = client.messages.create(
    model="claude-opus-5-6",
    max_tokens=1024,
    tools=tools,
    tool_choice={"type": "auto", "disable_parallel_tool_use": True},
    messages=[{"role": "user", "content": "What's the weather in San Francisco?"}],
)
tool_use = next(block for block in response.content if block.type == "tool_use")
print(f"Claude called {tool_use.name} with {json.dumps(tool_use.input)}")
```

Sample output: `Claude called get_weather with {"location": "San Francisco, CA"}`

**Check your understanding**

1. *Which keys define a tool of your own?* They are `name`, `description` and `input_schema`, and the object is listed in the request's `tools` parameter.
2. *Why does the `description` matter?* It is one of the two things, along with the user's request, from which Claude decides whether to call the tool.
3. *The script prints `name` and `input`. Which other field of the `tool_use` block will you need?* You will need `id`, which the later `tool_result` block cites as its `tool_use_id`.
4. *What does `disable_parallel_tool_use` change?* Set to `True` inside `tool_choice`, it asks Claude for at most one tool call in each turn. Under parallel tool use, one response can call several tools at once, and `next(...)` would pick up only the first `tool_use` block.
5. *Did any weather lookup happen?* No. `get_weather` is a client tool, so running it is your application's job.